**My CRM leads mostly have no company attached. I've heard lead enrichment is optional for `lead-triage` in the Small Business plugin. True?**

True. For the customer follow-up headache, the `smb-onboard` checklist in Anthropic's Small Business plugin allows one optional third connector category after CRM and mail: lead data and enrichment, which fills in company size and industry when the CRM's leads carry no company record. Because it is metered, costing credits per row, it is never the first ask and the checklist never names it by vendor. If you already have such a tool, it is connected after the CRM and `lead-triage`, the recipe that ranks callbacks, uses it. If you do not, the recipe runs without it.